Keep your own copy of a secret if Claude might need it again after you remove it. No response from the Claude Tag API contains the secret, so it can't be read out of a Claude Tag Bundle beforehand, and re-adding the credential requires sending it. This matters most ahead of deleting a Bundle credential, an irreversible step in this beta API for Claude Enterprise organizations.